Runlayer supports linked billing, a feature that is in beta. It is open to a customer whose Claude Platform organization is billed directly by Anthropic. Such a customer can link that organization in Runlayer, and Anthropic then bills the customer for the Claude usage that takes place there. Runlayer is an AI security and enablement platform powered by Claude and listed in the Claude Marketplace.